Imagine the primary thread's agent in a Claude Managed Agents (beta) session delegating a task and telling the subagent to run a certain tool. That message carries no weight as your intent, and neither does anything else in the subagent's thread, where your client posts no messages. Your own `user.message` events are different: they can lead the server to allow a tool call that would otherwise be denied. This is how intent works under the `auto` permission policy.